Research, customer service, financial planning and supply chain operations are the areas Anthropic named for the expansion of AI agents beyond coding, which it called their proving ground and only a beginning. Anthropic predicted that disproportionate value will go, as the technology matures, to "the organizations that build expertise now." The forecast appeared on December 9, 2025, in "How enterprises are building AI agents in 2026."